After a new Model Context Protocol (MCP) specification release, a bootcamp instructor finds he has to double-check the quickstart he teaches from. He asks how these examples are kept in step with the spec.

According to the MCP roadmap of 2026-11-16, MCP's SDKs, reference servers and quickstarts are maintained by hand. The maintainers say this works but want a different model under "Improved SDK Developer Experience." The specification and a human-reviewed conformance test suite would become the source of truth, with more of these artifacts derived from them.

The intended result is that SDKs and examples get regenerated and revalidated as part of every release instead of being repaired afterward. For the instructor, this is a stated goal and not yet how things work; the roadmap reflects current thinking, and its items may shift or be deferred.